Retries do not earn a model call extra time on a self-hosted Claude Managed Agents server. The call is canceled after 20 minutes by default with every retry counted, and the setting behind this is `limits.model_call_timeout` (`CMA_LIMITS__MODEL_CALL_TIMEOUT`). A stalled response is handled by a shorter clock that works per attempt. After 5 minutes by default with nothing delivered, the server gives up the attempt, and `limits.stream_idle_timeout` (`CMA_LIMITS__STREAM_IDLE_TIMEOUT`) adjusts that period.